**Turning a website or an existing deck into a brand board**

A firm's logo, imagery, fonts and colors can be pulled from its website and/or from an existing deck or PDF, then laid out as a brand board. Four formats are available for that board: HTML, PDF, PPTX and React. The captured brand is also saved to Carta. The Carta Investors plugin for Claude does this work through its `carta-brand-extraction` skill.